An animal shelter's adoption site turns volunteer notes into short temperament tags such as "shy" or "good with cats". It runs on Claude Sonnet 5.5, and every Messages API request tells Claude to skip reasoning up front. The volunteer who maintains the code now wants to move to Claude Sonnet 5.6.

One line has to be dealt with before that move:

```python
thinking={"type": "between_tools"},
```

Claude Sonnet 5.6 always thinks, and code that turns off thinking fails on any model that always thinks. The replacement is low effort: remove the thinking-off setting and start at `low` effort. That choice is portable, because low effort works on models that always think and also on models that let thinking be turned off. The shelter can make the change while still on Claude Sonnet 5.5, check the tags, and switch the model name afterward. At lower effort, Claude can still think about the rare hard request.